Placing a coding session beside a company's internal services, toolchains and security controls means running it within the company's network. Someone can start a Claude Code session from mobile, the web, the desktop or a routine and have it execute there when the organization uses self-hosted environments, a Claude Code feature that Anthropic described as in public beta in August 2026.